A gym chain's front-desk bot mostly answers quick questions about opening hours. Its developer replays real customer chats on Claude Fable 5.1, sees no discarded reasoning, and must write a status line for his manager. Almost none of the chats contain reasoning.

The measurement concerns preserved thinking, the Claude API check that each replayed `thinking` block matches the conversation that produced it. When production traffic really carries little thinking, a clean result shows low exposure to that check. It is not a pass for the application code, since few blocks were verified.

His report should state that the traffic holds little thinking. To test the code itself, he makes a separate capture using tasks that need reasoning or a raised `output_config.effort`, with everything else kept as production sends it.